**Allowing MCP servers from plugins only**

Some administrators want Claude Code's MCP servers to arrive through plugins and not through entries that users write into `.mcp.json` or `~/.claude.json`. One side effect deserves attention before rollout: skills-directory plugins will no longer load as plugins, although servers from other plugins continue to load. This behavior is the "plugin servers only" pattern, and it is enabled by including `mcp` in the `strictPluginOnlyCustomization` list.